# Installation settings and shares compared

Two separate mechanisms control who can use a plugin in a Claude Enterprise organization, and the plugin's owner decides which one applies.

| | Installation settings | Shares |
| --- | --- | --- |
| Apply to | Organization-owned plugins | Member-owned plugins |
| Audience | The organization, plus one setting per role-based access control group | Every member, a group, or named members |
| Plugins API access | Read, set, remove | List only; the owner shares in claude.ai |

## Installation settings

A setting holds one of four values:

- `required`: installed, and members cannot remove it.
- `auto_install`: installed, but removable.
- `available`: installed on request.
- `not_available`: hidden.

The value travels in fields named `installation_preference`. On the plugin and marketplace objects it appears in `organization_installation_preference` and `default_installation_preference`. A marketplace is a container of plugins.

The organization-wide value comes from the first of these that exists: the plugin's own organization-wide setting, its marketplace's default, or `not_available`. It is reported in `organization_installation_preference`, and `organization_installation_preference_inherited: true` marks a value taken from the marketplace default. Giving the plugin its own organization-wide setting ends the inheritance, and removing that setting restores it.

Members outside every group that holds a setting receive the organization-wide value. Other members receive the most permissive setting among their groups instead, in the order `required`, `auto_install`, `available`, `not_available`.

## Shares

`GET /v1/organizations/plugins/{plugin_id}/shares` returns who the owner shared the plugin with. A listed share does not prove access. When the organization turns off a kind of sharing in its claude.ai settings, shares of that kind remain listed yet grant nothing while the setting is off, and nothing in the list indicates that state.